**In the Zoom plugin's `throttledRequest` example, it always waits until the reset time when quota runs low, correct?**

Not always. That example, from the rate-limiting guide of the partner-built Zoom plugin in Anthropic's knowledge-work-plugins repository, acts once remaining quota falls under 10%. It converts the `X-RateLimit-Reset` Unix timestamp to a wait in milliseconds, then sleeps only when that wait is positive and below 10,000 ms. Outside that range it returns without pausing. When the reset header is missing, it sleeps 1,000 ms instead.

```javascript
const resetTs = response.headers.get('X-RateLimit-Reset');
if (resetTs) {
  const waitMs = (parseInt(resetTs) * 1000) - Date.now();
  if (waitMs > 0 && waitMs < 10000) {
    await sleep(waitMs);
  }
} else {
  await sleep(1000);
}
```

Absent `X-RateLimit-Remaining` or `X-RateLimit-Limit` headers default to 999.